# Planning memo: adding Resumable Messages to an internal Claude gateway

Our gateway forwards requests from several teams to Claude models on several platforms. Supporting the Resumable Messages beta, in which a token lets a later request resume an unfinished turn, requires four changes.

**Model allowlist.** Enable the feature for `claude-opus-4-8`, `claude-opus-5`, `claude-opus-5-5`, `claude-opus-5-6`, `claude-sonnet-5`, `claude-sonnet-5-5`, `claude-sonnet-5-6`, `claude-haiku-5-5`, `claude-fable-5`, `claude-fable-5-1`, `claude-fable-5-2`, `claude-mythos-5`, `claude-mythos-5-1` and `claude-mythos-5-2`.

**Routing.** The beta runs on Microsoft Foundry, both variants of Claude Models on Google Cloud (Google managed and Anthropic managed), Claude Platform on AWS, Amazon Bedrock and the Claude API. Our `bedrock-runtime` route calls Converse, which doesn't offer the feature, so these requests must use InvokeModel. Bedrock in AWS GovCloud doesn't offer it.

**No rewriting of resuming requests.** The gateway parses and rebuilds JSON bodies. A different key order can count as a change and produce a 400 with `resumption_request_changed`. The same code results from a field, block, beta header or user profile that departs from what the token allows, and from a `max_tokens` value that is too low. The token survives this error: correct the request and send that token again.

**Handling `resumption_token_unusable`.** This 400 has three causes: the token has expired, the request falls outside the token's scope, or the API can't use the token. Only the scope case is fixed by resending, and the resend must come from inside the scope. For the other two, the gateway passes the error to the caller, who continues the turn without a token.